**`setup-zoom-websockets`**

`setup-zoom-websockets` is a reference skill, invoked as `/setup-zoom-websockets`, that ships in the partner-built Zoom plugin for Claude. The plugin lives in Anthropic's knowledge-work-plugins GitHub repository and helps plan, build and debug Zoom integrations. This particular skill covers Zoom WebSockets. It is meant to be used after routing to a low-latency event workflow, in cases where persistent connections, faster event delivery or security constraints make WebSockets preferable to webhooks.